**Our Claude Desktop profile already has `refuse` for SSH hosts. Does it carry over when a device moves to an admin console organization?**

No. After a device moves to an admin console organization, a `refuse` value for `sshHostSandboxUnavailable` from the device's profile doesn't apply, and neither does one from the profile's bootstrap server. Code sessions over SSH from that device can then still run on a host where your policy's sandbox can't start.

Where the Enterprise Admin Console delivers your Claude Desktop configuration, set `sshHostSandboxUnavailable` in the console, because Claude Desktop drops a device management profile's value. Check for devices that have moved when you review where sessions still run under `refuse`.